**Should I re-save the Encryption key setting after a rotation in Google Cloud KMS?**

I rotated the material on our key this morning. My instinct is to open the Data retention page and pick the key again so Claude notices.

**Answer:** Leave the setting alone. A customer-managed key (CMEK) is the key you hold in your own key management service, which Anthropic uses to encrypt your data. On Claude Platform, rotating the key material within that same key is supported and needs no change in the Claude Console. The workspace carries on with the key it's attached to.

A different key is another matter: attachment is permanent, so that requires a new workspace. CMEK access comes through Enterprise Frontier Safeguards (in beta) or Enterprise Data Controls.